When a package has a vendor-specific or proprietary license, no license file, or a license file that conflicts with its headers, Claude is told to stop and not assume it is permissive; such cases are classed as other / custom / unknown. Licenses that restrict commercial use, competing-service use or both are not open source even though their code is available. SSPL, BUSL, Commons Clause, Elastic License, Confluent Community and the fair-source family fall in this non-OSI source-available group, and each must be read individually. Both rules come from the `oss-review` skill in the ip-legal plugin of Anthropic's claude-for-legal repository.